Claude Cowork runs its sessions remotely in the cloud. Sessions and files live with the user's Claude account, so they follow the user across desktop, web and mobile. A task can be started on one surface, steered from another, and its finished output picked up wherever the user happens to be. In sessions in the cloud, Claude keeps working after the user closes their laptop or steps away. Cowork requires a paid plan, and Enterprise use on web and mobile needs an owner to enable it.